**Question:** Experienced with EFS for our own org, now offering it to customers on Claude Platform. Are there events for a customer's key or storage failing, and is recovery a separate procedure?

**Answer:** There are events, and recovery is the procedure you already know. On Claude Platform, a platform offering Enterprise Frontier Safeguards (EFS) can subscribe to encryption key events and to customer-owned storage events. They give you a way to learn about a failure besides the email Anthropic usually sends your organization, which you shouldn't count on alone.

Recovery works the same as for any failed key or failed bucket. When the customer holds the key or bucket, tell them about the failure so they can fix it in their cloud account.